How big is this company, is it growing, and is it healthy? A sales rep needs those three answers, and the S&P Global plugin's Sales / Business Development tear sheet gives them in a table capped at three rows. Revenue, gross margin % and employees each appear for two fiscal years, prior and latest, with a year-over-year change; a private company's table may hold just revenue and employees. There is no net income, balance sheet, EBITDA or EV (enterprise value) multiple, since the equity research version can be requested for more depth. The table is titled Financial Snapshot.